Ten days after paying for another period of Claude Pro, a marketing consultant named Aisha wants to move up a plan. She is holding off because she doesn't want to pay twice for the same days.

An upgrade from Claude Pro to the Claude Max plan accounts for that unused time. Her billing cycle restarts on the day she upgrades. She is charged for a full billing cycle of Max, minus a prorated credit, meaning a credit in proportion to the time left on her Pro plan.

She upgrades by logging in, selecting "Upgrade to Max," choosing the 5x or 20x usage tier and confirming. One exception applies: subscriptions bought through Google Play show no discounted charge, because the unused value is converted into extra days on the new plan.